Doing away with elaborate predefined workflows is the future one customer experience executive pictures, with AI-powered digital workers taking on complex tasks from requests made in natural language. He described such a worker as "an individual persona that you can send information or requests to, and it does it on your behalf." This is a vision for the future, quoted in the Claude case study on Humach, and it comes from Humach's Chief Product Officer, Bruce Sharpe.